Customer Support is a plugin listed in the Claude marketplace that turns Claude into a support co-pilot for a support team. Its work covers triaging tickets, drafting responses and escalating issues. The plugin also researches customer context and helps build a team's knowledge base, which it does by turning resolved issues into self-service content.